**Q: When I ask for per-asset cost basis with the TRES Finance plugin, do assets with no calculated cost basis just get dropped from the results?**

No, they stay in the output. The tres-cost-basis skill in the TRES Finance plugin for Claude Code tells Claude to fetch every page of `assetBalance` results first and then sort the rows into two groups. Group 1 holds assets whose nested `costBasis` field is not null, meaning cost basis data exists. Group 2 holds assets where `costBasis` is null and `calculatedBalance` != 0, meaning the wallet has a balance but nothing was calculated for it. The skill says to always show both groups so that you see the complete picture.